An alerting rule at a construction-estimating firm sorts its Access Transparency checker's problems into two bins: "our bug, open a low-priority ticket" and "check failed, page someone." The on-call engineer must place one case. The checker holds a correctly signed snapshot that Anthropic's log served earlier, and the log can no longer show that it builds on it.

This belongs in the second bin. With the transparency log (beta), the snapshot is a checkpoint, and `GET /v1/compliance/transparency_log/consistency?from={size}` supplies proof that the latest log extends it. The log is append-only, so it should still contain everything that checkpoint covered, unchanged and in the same order. If the log can no longer prove that it extends a checkpoint it once signed for the organization, the engineer treats that as a verification failure, not a usage error.